`GetSkill` covers four read routes on Claude Platform on AWS:

```text
GET /v1/skills/{id}
GET /v1/skills/{id}/versions
GET /v1/skills/{id}/versions/{version}
GET /v1/skills/{id}/versions/{version}/content
```

The last route means that a read-only principal can download skill bytes and is not restricted to listing skills. The remaining Skills IAM actions are `CreateSkill` for `POST /v1/skills`, `ListSkills` for `GET /v1/skills`, `DeleteSkill` for `DELETE /v1/skills/{id}`, and `UpdateSkill` for creating and deleting skill versions.